**`workspace_role` in a service account membership record**

`workspace_role` is the field that states which role a service account holds in a specific workspace. The Claude API's beta Get Service Account Workspace Member endpoint includes it in the membership record it returns, and the value applies to the workspace named in the request path. In a sample 200 response the field reads:

```json
"workspace_role": "workspace_admin"
```

Fetching the record takes an OAuth access token with the `org:admin` scope, not an Admin API key.